**`INVALID_JSON` reporting has one excluded case**

`INVALID_JSON` reporting means sending Claude a `tool_result` with `is_error: true` whose content wraps tool input that would not parse after fine-grained tool streaming. Its scope stops at strict tools in one situation. A strict tool call's content block can stay open with its input cut short, even when `eager_input_streaming` is on. For that call the application builds no error result and does not send the open block back: the next request to the Claude API simply omits it. Run a strict tool only when the stop reason is `tool_use`.